"It only needed one more setting," says a developer whose bus-route checker has just hit a configuration error. He wanted Claude to search pages for stop names, so he switched the ability on when constructing `RouteBrowser`, his own Python driver class:

```python
browser = RouteBrowser(backend, configs={"find": {"enabled": True}})
```

`RouteBrowser` is built on the browser toolset in the Anthropic Python SDK, which is in beta, and it has no `find` implementation. In this toolset each browser action is a member, and `configs` holds per-member settings. Whether enabling a member is valid depends on the class: if the class doesn't implement the member and doesn't override `execute`, enabling it is a configuration error.

The direct fix is to implement `find` in the driver, returning a string. A class that overrides `execute` avoids the error, because the SDK then counts every member as implemented, including ones the driver can't serve.